**Q: Claude Desktop just showed me an "Extensions Disabled" dialog, and one of my extensions says "Not allowed in your current organization." I didn't change anything. What happened?**

Those messages are what members see when their Team or Enterprise organization has the desktop extension allowlist on. With the allowlist active, Claude Desktop turns off two kinds of installed extensions: ones you installed from the directory that aren't on the organization's list, and any you installed from an `.mcpb` file, the package format for desktop extensions. You get the **Extensions Disabled** dialog, and each affected extension is marked **Disabled** along with **Not allowed in your current organization.** If you need the extension, ask an admin to add it to the list so you can use it from the directory.